A block in the Claude Messages API whose `type` is `"code_execution_output"` carries one other field, a string named `file_id`. This two-field shape is defined under two names. One is `CodeExecutionOutputBlock`, and the other is its param counterpart, `CodeExecutionOutputBlockParam`. The value of `file_id` below is a placeholder.

```json
{ "type": "code_execution_output", "file_id": "<file id>" }
```